**Q: How long can Claude Opus 5.6 run on a hard task without hand-holding?**

Hours, by Anthropic's account. The company's changelog announcement says that Claude Opus 5.6 "can work for hours with little steering on complex jobs." Steering here means the direction a person gives the model while it works, and the claim is that Opus 5.6 needs little of it. Anthropic gives two examples of such jobs. One is auditing a large codebase. The other is tracing an outage to its root cause. Anthropic makes this claim about Opus 5.6 specifically, and it describes Claude Sonnet 5.6, announced alongside it, as built for everyday, high-volume work.